"Humanness" has no definition for a de novo protein sequence, which leaves aggregation and epitope content as the levers that can be computed, while the real immunogenicity assessment happens in vitro. What can be reported depends on tools: with an HLA-II epitope predictor at hand, predicted epitope density is compared with reference proteins, and without one the topic goes under "not checked". That is how item B9 in the developability profile of Anthropic's binder-gauntlet skill treats immunogenicity for designed binders.